**Did any Claude 1 or Instant version outlast the others?**

No. On Anthropic-operated platforms such as the Claude API, both families were retired as a group on a single day, November 6, 2024, with no later date for the higher version numbers. The group had seven model IDs. From Claude Instant came `claude-instant-1.0`, `claude-instant-1.1` and `claude-instant-1.2`; from Claude 1 came `claude-1.0`, `claude-1.1`, `claude-1.2` and `claude-1.3`. Partner-operated platforms choose retirement dates independently, so theirs can differ.